**Organizational groundwork for enterprise AI**

Anthropic's Enterprise AI Transformation Guide opens its method with Step 1, "Lay the foundation." Its premise is that enterprise-wide AI transformation begins with organizational groundwork that makes adoption sustainable and impact measurable. That groundwork includes defining an AI strategy, driving alignment and establishing a clear AI governance framework. Anthropic says these practices come from its own experience working with leaders on their organizations' AI efforts.

Strategy comes first, and the guide keeps it narrow. A successful transformation, in its account, starts with a few clear pilot projects tied to business objectives. A company should look at its current pain points and its potential for sustained improvement, find where AI can make a meaningful difference, and avoid trying to transform everything simultaneously.

Alignment concerns the executives. The guide calls their alignment critical and asks them to hold two things in view. One is the opportunity, which includes potential gains of 20-30% in productivity, speed to market and revenue, a figure the guide attributes to PwC. The other is the difficulty: substantial upfront investments, cultural resistance and organizational change barriers. Approving a project once does not meet the standard, since leaders are expected to keep supporting it through the implementation challenges that will inevitably arise.

Technology by itself cannot carry the transformation, the guide argues, because people and processes have to evolve alongside it. Organizations that leave change management as an afterthought often struggle with adoption.

Before any pilot launches, the guide advises setting concrete success metrics that stakeholders understand and accept. These typically span four dimensions: adoption, efficiency, quality and satisfaction.